**Is it only Workato's own executives talking up MCP in the Claude case study, or do outside companies weigh in?**

Executives from two other companies are quoted in Anthropic's case study on Workato. Laurent Farci, Chief Information Officer at .monks, said: "MCP is quickly becoming the standard for how AI works with corporate applications." He added that Workato Enterprise MCP, Workato's managed connections between AI and business systems, lets organizations connect AI to business capabilities securely from day one. Angela Stewart, Vice President of Enterprise Solutions at Nasdaq, called MCP "the universal bridge between AI and enterprise action," one that provides secure, governed and instant access to business capabilities.